**Q: If my JWT already identifies the issuer and the workload, why does the token exchange also need a rule ID?**

Anthropic never looks for a matching rule on your behalf. In Workload Identity Federation, federation rules (`fdrl_...`) are evaluated by ID, and there is no implicit rule search. Your client specifies which rule to use in the exchange request, and Anthropic verifies that the JWT satisfies the match criteria of that rule.

A single issuer can have many rules, each with its own target service account, scope, and token lifetime, so the ID determines which of them applies. It also means that a JWT is checked only against the rule you named. If it fails that rule's matchers, a different rule on the same issuer that it would have satisfied isn't tried.